Server-side fallback, a beta feature of the Claude Messages API, reruns a refused request on another model within one API call. With streaming, the first model may already have written part of its response by the time the handover happens. In that case the assistant turn isn't returned in full on the next request: certain blocks have to be left out. Anthropic lists those blocks under the heading "Send the turn back". The `fallback` block, which marks the handover between models, stays in the turn.